**From vendor files to a completed portal form**

Vendor details stored in a local folder can end up in a procurement portal's intake form without being retyped. Claude reads them from the chosen folder, opens the portal in a new browser tab and enters them into the form. The vendor onboarding example from Claude Academy has Claude stop once the form is filled, so that the user reviews and submits it. The feature behind this in Cowork is the Claude in Chrome connector.